**Q: Which tax reports can I look at through the Summ connector, and can I see why a figure came out the way it did?**

Three kinds of report are named in the Summ connector's Claude marketplace listing: capital gains, income and inventory. You can ask your AI assistant to check them for any tax year. As for understanding a figure, the connector also lets you review your tax settings and see how they affect a calculation. Both requests are made in plain language once your account with Summ, a service that builds crypto tax reports from exchange, wallet and blockchain history, is connected to the assistant.